**"Service Starts But View Never Appears"**

"Service Starts But View Never Appears" is the first entry on the iOS Common Issues page in the contact-center skill of the partner-built Zoom plugin for Claude. It attributes the symptom to one of two things: the app is missing its handling of `fetchUI`, or the navigation presentation path is wrong. The fix it gives concerns the returned view controller, which must be pushed or presented on the main thread.